A freelance writer, Ingrid, has built the `research-agent` container image from Anthropic's claude-cookbooks repository. She has one background question for an article and wants to know how to hand the container both her question and her credentials without starting a server.

Ephemeral mode, the Tier 1 Local Docker path that runs one prompt and exits, takes both as environment variables:

```bash
docker run --rm \
  -e ANTHROPIC_API_KEY="$ANTHROPIC_API_KEY" \
  -e PROMPT="What is the Claude Agent SDK?" \
  research-agent
```

`ANTHROPIC_API_KEY` carries the API key, copied here from the variable of the same name in her shell. The agent image requires it. `PROMPT` holds the single question, so Ingrid replaces the example text with her own. The last argument, `research-agent`, is the name that the image received at build time.